Mei is packaging a Claude Code plugin for several teams, and each team will point it at its own service address later. She wants to reserve a slot for that connection without everyone seeing a failure right after installing.

A placeholder entry handles this: a remote MCP (Model Context Protocol) server whose configuration has an empty `url`.

```json
{
  "mcpServers": {
    "example": { "type": "http", "url": "" }
  }
}
```

Claude Code shows such a server as `not configured` in `/mcp`, in `claude mcp list`, and in the `/plugin` manager. It doesn't attempt to connect, and it doesn't report the entry as an error or a setup issue. Anyone opening the server's detail view in `/mcp` reads `No URL configured for this server`. When a team has its address ready, setting the entry's `url` connects the server.